An Inference hooks verdict is the reply that a Claude Enterprise organization's AI security server gives about a governed request, and it takes the form of a small JSON object. The allow form looks like this:

```json
{"action": "allow"}
```

After that reply, inference proceeds normally. A `deny` has the opposite result: the request is rejected and the model never receives it. Every denial also produces a record in the organization's Activity Feed.